Each risk detection check on a self-hosted Claude Managed Agents server handles every new or changed session in this order:

1. Your server sends the session and the agent's setup to Claude.
2. Claude sends findings back to your server.
3. If automatic pause is turned on, your server pauses agents that have several high-risk sessions.
4. Your server gives your team the results and alerts.

The reviews are calls to Claude Haiku 5.5, and step 3 applies only when automatic pause is on.